**How to deploy the Month-End Closer as a Claude Managed Agent**

Anthropic's GitHub repository anthropics/financial-services includes a Month-End Closer agent for accruals, roll-forwards and variance commentary. Analysts can install it as the `month-end-closer` Cowork plugin. A platform team can instead deploy it from `managed-agent-cookbooks/month-end-closer`, the Managed Agent cookbook for `POST /v1/agents`, which draws on the same source as the plugin.

1. Change into the `managed-agent-cookbooks/month-end-closer` directory, since the script path below is relative to it.
2. Export two environment variables, `ANTHROPIC_API_KEY` and `GL_MCP_URL`.
3. Run the deploy script with the agent's slug.

```bash
export ANTHROPIC_API_KEY=sk-ant-...
export GL_MCP_URL=...
../../scripts/deploy-managed-agent.sh month-end-closer
```

The script uploads skills, creates the leaf workers and calls `POST /v1/agents` with the resolved config. Sample steering events for driving the deployed agent are in `steering-examples.json`.

Before the first run, check what the deployed agent can and cannot do to the general ledger (GL). One connector exists in the whole template, internal-gl, and it is read-only. It belongs to the `rollforward` / Orchestrator tier, which works with the `Read`, `Grep`, `Glob` and `Agent` tools and never handles untrusted documents.

Look for results on disk rather than in the ledger. The `poster` worker writes an Excel close package to `./out/close-package-<entity>-<period>.xlsx`, and any journal entry (JE) drafts are staged without being posted to the GL.